Having rated half of his ten sales reps at the top level, Marcus wonders whether he has been too generous. He wants something to hold his numbers against before the ratings meeting.

The calibration template of the `performance-review` skill in Anthropic's human-resources plugin, produced by `/performance-review calibration`, includes a Rating Distribution table for this comparison:

```markdown
### Rating Distribution
| Rating | Count | % of Team | Company Target |
|---|---|---|---|
| Exceeds Expectations | [X] | [X]% | ~15-20% |
| Meets Expectations | [X] | [X]% | ~60-70% |
| Below Expectations | [X] | [X]% | ~10-15% |
```

Each row sets the team's count and percentage beside the template's Company Target column: about 15-20% Exceeds Expectations, about 60-70% Meets Expectations and about 10-15% Below Expectations. These approximate ranges are the figures written into the template. Marcus's five of ten would show as 50% next to a target of about 15-20%.